For a system prompt that does not change from one request to the next, the Claude API TypeScript SDK offers a way to mark it for prompt caching. The text goes into a block of `type: "text"`, the block goes into an array passed as `system`, and the marker on the block is `cache_control` with the value `{ type: "ephemeral" }`. A short, simple prompt can stay a plain string instead, such as `system: "You are a helpful coding assistant. Always provide examples in Python."`.

```typescript
const response = await client.messages.create({
  model: "claude-opus-5-6",
  max_tokens: 16000,
  system: [
    { type: "text", text: STABLE_SYSTEM, cache_control: { type: "ephemeral" } },
  ],
  messages: [{ role: "user", content: "How do I read a JSON file?" }],
});
```